**Temp-file caching in a Claude Code status line script**

A temp-file cache lets a Claude Code status line script skip slow work on most of its runs. The status line is the customizable bar at the bottom of Claude Code that runs a script you configure and displays what it prints. That script runs frequently during active sessions. With a cache, the script saves expensive results, such as git information, to a temporary file and recomputes them only periodically, for example every 5 seconds. This matters for commands like `git status` and `git diff`, which can be slow, especially in large repositories.